`ANTHROPIC_AUTH_TOKEN` is ignored by the SDK client for Claude Models on Google Cloud (Anthropic managed), and so are `ANTHROPIC_API_KEY` and `ANTHROPIC_BASE_URL`. Setting any of the three changes nothing for that client, which authenticates with Google access tokens. The `ant` CLI matches the client on the base URL: requests for this offering aren't sent to `--base-url` or `ANTHROPIC_BASE_URL`. The offering's own base URL setting is `ANTHROPIC_GOOGLE_CLOUD_BASE_URL`, or `--google-cloud-base-url` in the CLI.